**Q: I searched our whole repo and the word "disabled" isn't in any Claude Sonnet 5.5 request, yet the Claude API insists "thinking is disabled". Is this a bug in the error?**

It's the intended wording. Search for `between_tools` instead. That type is how Claude Sonnet 5.5 turns thinking off, and in the effort errors the phrase "thinking is disabled" covers it too.

A request with `"thinking": {"type": "between_tools"}` and `output_config.effort` set to `xhigh` or `max` gets a 400 `invalid_request_error` saying the level isn't supported when thinking is disabled. Keep `"between_tools"` and lower effort to `high` or below, or switch to adaptive thinking by removing `thinking` or sending `{"type": "adaptive"}`.